**Q: I've assumed Zoom's Custom UI mode on Windows just takes over my window handle and draws straight onto it. Is that what happens?**

No. The Custom UI architecture page of the Zoom plugin for Claude says directly that Custom UI mode, where your app supplies its own meeting window, is not "HWND hijacking." (An HWND is a window handle.) The Zoom Meeting SDK for Windows creates child windows inside your parent window and renders into those children with its own Direct3D (D3D) pipeline. Your window and its WndProc, the window procedure that handles its messages, remain untouched. You own the parent window, and the SDK owns the WndProc of the video child window it creates.